**Q: "Adaptive thinking" is just a new name for extended thinking, right? I'm moving to Claude Opus 5.6 and planned to follow the extended thinking guide.**

Don't treat the two names as interchangeable. Claude Platform documents adaptive thinking separately from extended thinking, and the two guides cover different things. The extended thinking material deals with parameters such as `budget_tokens` and its requirements. The adaptive thinking material explains its own setup and how it works with effort levels, which are the settings of the Claude API effort parameter that trade cost against quality. The adaptive thinking guide is also the one with usage examples for Claude Opus 5.6, so it is the better starting point for your migration.